**I'm planning to trim old turns and drop a few tools to cut my Claude API bill. Is there anything to read before I write the change?**

Yes, read Anthropic's Preserved thinking page first. The preserved thinking check can affect any cost change that edits conversation history, `system` or `tools`, and it can also affect a switch of models. Both of your planned edits fall into that group. The page tells you which Claude models run the check and what a failed check does on each of them, so look up the exact model you call. Fetch it as soon as such a change reaches your shortlist, before you propose the diff. It also governs which history edits are valid: the client-side prune recipes in Anthropic's cost guide and cookbook do not account for it.